**Is the toolset the only computer use option for Claude Haiku 5.5 on Amazon Bedrock?**

*We run on Bedrock, and a colleague told me `computer_toolset_20260801` is mandatory for Claude Haiku 5.5. Is there another route?*

On Amazon Bedrock there is. Claude Haiku 5.5 supports computer use through the `computer_toolset_20260801` toolset, and on Bedrock it additionally accepts the `computer_20251124` tool when you send the `computer-use-2025-11-24` beta header.

Watch the dates in the names, because they look alike. The tool that Claude Haiku 4.5 uses is `computer_20250124`, with the `computer-use-2025-01-24` header, and declaring that tool in a request to Claude Haiku 5.5 returns a 400 error. A Bedrock integration coming from Claude Haiku 4.5 has to move to one of the two supported options.